The marketing-campaigns skill of the merchant agent in anthropics/commerce-agents names one guardrail for campaign work: the deployment's campaign budget cap. It also specifies the alternative Claude should offer when that guardrail is in play, which is the same send at the cap. The cap is described as belonging to the deployment that runs the merchant agent.